No program is granted by a linked cloud account alone. The link, which ties an AWS account, Google Cloud project, or Azure subscription to your Anthropic organization, proves that you administer the account where you use Claude. Three more conditions remain. Your organization needs approval for each program. Some programs have access levels that you turn on for each account. The platform also has to offer the program, because a link can't make it work on a platform that doesn't.